**A 503 that should not be retried**

Uploading a new Plugin to a Claude Enterprise organization can half succeed: the Plugin and its first version are saved, yet claude.ai cannot use them. Sending the same upload again does not help, since the saved Plugin now holds the name and the second attempt returns `plugin_name_taken`. The way forward is to read the stored Plugin's ID from `details` and create a version on it, which completes the Plugin. The Plugins API's Create Plugin endpoint (`POST /v1/organizations/plugins`) signals this state with HTTP 503 and `error_code` `registration_pending`.